Claude Science, which Anthropic makes available directly through Claude, has code execution tools whose location is configurable. They can be set to run isolated on the user's local computer, in Anthropic's cloud, on a lab Linux box, on an HPC (high-performance computing) login node, or on the user's own compute cluster.